**Two support tickets, two wordings, one problem**

An IT help desk technician had two tickets from developers who couldn't reach their desktop coding sessions from a browser. The error texts differed, so he filed them separately.

Both concern Remote Control, which connects a local Claude Code session to claude.ai/code or the Claude mobile app. In v2.1.281 and later, when Claude Code can't fetch the organization's policy and has no saved copy, the wording depends on how Remote Control was started.

`/remote-control` or `claude remote-control` shows this, followed by what to do next:

```text
Couldn't verify your organization's policy for remote control.
```

Auto-connect at session start shows:

```text
couldn't verify your organization's policy — check your network connection and try again
```

The auto-connect text is prefixed with `Remote Control failed` in the notification and `Remote Control disconnected` in the conversation. That session then leaves Remote Control off.